An operations lead retired an old bundle of Claude Code access policy last month and wants to know how much went with it. Her workaround was a hand-kept spreadsheet, which nobody updated.

The Compliance API activity feed answers this. The bundle is a Claude Code agent proxy profile, and deleting one records a `ccr_agent_proxy_profile_deleted` activity:

```
GET /v1/compliance/activities?activity_types[]=ccr_agent_proxy_profile_deleted
```

The activity reports three totals: `deleted_credential_count`, `deleted_destination_count` and `deleted_rule_count`. These are best-effort figures, and each has a companion flag: `deleted_credentials_unknown`, `deleted_destinations_unknown` and `deleted_rules_unknown`. She reads the flag before the number. When a flag is true, the matching count could not be determined, so a 0 there does not mean the profile had no credentials, destinations or rules.